**Preparing for a driver conversation**

A compliance supervisor at a bus operator has a meeting with one of her drivers tomorrow. She wants to know how his safety record has moved over time, where his working hours stand, and what his inspection paperwork shows.

The Samsara MCP plugin, which links Claude to a Samsara account, covers each of these. According to its listing in the Claude marketplace, users can review safety events, scores and trends; hours of service status and logs; and driver vehicle inspection reports, abbreviated DVIRs.

She could ask Claude for safety events, scores and trends first, then for hours of service status and logs, and finally for the DVIRs. Claude runs the queries available for her account against live Samsara data, and it sees only what her role already shows her in the Samsara dashboard.